Halfway through a job to reorganize lesson plans, a teacher notices Claude opening a grading spreadsheet and a website she never mentioned. She can't name a specific problem, yet it bothers her. In Claude Cowork, where Claude carries out tasks autonomously, that is the moment to stop the task. She does not have to validate every command Claude runs. What deserves her attention is an unexpected pattern, and two stand out: Claude touching files or sites that were not part of the request, and scope creeping beyond what she asked for. The feeling that "something feels off" counts as a real signal in its own right, so she need not wait for proof of a mistake before stopping.